When a CI job needs to block a merge or publish a summary based on what Claude found in a GitHub pull request, it can get machine-readable counts from Code Review, Claude's managed review service. Fetch the `output.text` field (the Details text) of the check run named `Claude Code Review` and parse only its opening line. File names from the pull request can appear further down, so ignore everything after line one. That opening line, an HTML comment wrapping JSON with one count per severity level, is called the severity line:

```text
<!-- code-review-severity: {"nit":1,"normal":2,"pre_existing":0} -->
```